Fabric swatch scans and weaving spec sheets feed a textile mill's quality-control app, which reaches Claude through Claude Models on Google Cloud (Anthropic managed). Its developer keeps a helper that reattaches the full spec sheet to every call. He would like to retire the helper without blocking a planned agent that compiles weekly defect summaries.

The Files API replaces it. On Claude Models on Google Cloud (Anthropic managed), uploaded files can be used in the Messages API and in Managed Agents, and both are Available on all models.

After one upload, the spec sheet's `file_id` goes in a `document` block and a scan's `file_id` goes in an `image` block of a Messages API request. The block must match the file type, or the request fails with a 400 error. The Managed Agents session can mount the same uploads in its sandbox, read-only, under `/mnt/session/uploads`.